The Productboard connector for Claude includes these tools for retrieving, searching and operating on entities:

```
entities_get_entities
entities_search_entities
entities_hybrid_search
entities_get_entity_relationships
entities_describe_entity_hierarchy
entities_get_entities_guide
entities_entity_operations
```

The seven belong to the group of 11 tools whose names begin with `entities_`, out of 24 in the Claude marketplace listing. Productboard is a product management platform where teams capture customer feedback, plan features and initiatives, and write specs.